The Console.log Strategy is Step 4 of the Debugging Guide in the archived repository anthropics/riv2025-long-horizon-coding-agent-demo. It favors descriptive logs with context and contrasts them with bare ones:

```javascript
// GOOD: Descriptive with context
console.log('[VirtualFileSystem.writeFile] Starting:', {
  path: filePath,
  contentLength: content.length,
  mode: this.mode
});

// BAD: No context
console.log('here');
console.log(data);
```

The guide has the coding agent place logs at function entry points (inputs), before conditionals (decision data), after transformations (results), before returns (outputs) and in catch blocks (errors).